**I'm about to report a problem with Claude Code Action, and I assume I have to attach my whole workflow file or the report won't count. Is that right?**

Not quite. The bug report template in anthropics/claude-code-action has a heading called "Workflow yml file", and its wording is a suggestion with a condition attached: "If it's not sensitive, consider including a paste of your full Claude workflow.yml file." The template asks for the full file when you do share it, but it says "consider", and it limits the request to files that aren't sensitive. If your workflow.yml is sensitive, the template doesn't ask you to paste it.